To spread Claude in Amazon Bedrock traffic over several regions of a single geography, use an inference profile. Tokyo and Osaka (`ap-northeast-1`, `ap-northeast-3`) fall under JP. Sydney and Melbourne (`ap-southeast-2`, `ap-southeast-4`) fall under AU. Frankfurt, Zurich, Stockholm, Milan, Spain, Ireland, London, and Paris (`eu-central-1`, `eu-central-2`, `eu-north-1`, `eu-south-1`, `eu-south-2`, `eu-west-1`, `eu-west-2`, `eu-west-3`) belong to EU. Canada's `ca-central-1` joins `us-east-1`, `us-east-2`, `us-west-1`, and `us-west-2` under US.